Patterns taken from numerous customer implementations make up Anthropic's part of a joint webinar with Asana, and a closing Q&A puts questions about implementing AI agents at scale to both of its speakers. One of the two is Tony Chang, AI Studio Product Lead at Asana. The other, who presents the customer patterns, is Janak Sevak of Applied AI at Anthropic. The webinar is available on demand as "How Anthropic and Asana transform work at scale with AI agents."